Who will hold the key, and who will hold the bucket? A company answers this before it begins preparing to offer Enterprise Frontier Safeguards (EFS) on Claude Platform, because the answer shapes how it connects a bucket and creates its EFS workspace. In one case neither of those steps is performed at all: all of the company's customers keep their own key and their own bucket. Settling this question is the prerequisite known as choosing a path.